**`workspace.git_worktree`**

`workspace.git_worktree` is a field in the stdin JSON for a Claude Code status line script. It holds the git worktree name when the current directory is inside a linked worktree created with `git worktree add`, and it is absent in the main working tree. It is populated for any git worktree. The separate `worktree.*` fields are narrower: they are present only while the session is in a Claude Code worktree session.

```json
{
  "workspace": {
    "git_worktree": "feature-xyz"
  }
}
```